# Practice Problems: Tool Use Efficiency in the Claude API

**Problem 1.** A travel assistant checks fares on 25 routes with standard tool use, calling one fare tool after another. Explain why it grows slower and consumes more tokens as routes are added.

*Answer.* Standard tool use makes each call a round trip: Claude calls, the result enters its context, Claude reasons, and the next call follows. Latency and tokens accumulate along the chain, and most of the fare data is never needed again.

**Problem 2.** The assistant needs only the cheapest route. Which feature fits?

*Answer.* Programmatic tool calling, in which Claude writes the calls into a script that runs in the code execution container. It is the choice when many calls are chained, or when intermediate results are large and ought to be filtered before reaching the context window. Here the chain is long, and a single fare is all that has to come back.

**Problem 3.** An operations agent has 300 tools, and a typical request uses two. Does programmatic tool calling address this?

*Answer.* The burden here is tool definitions rather than tool results, so the tool search tool is the match. This server-side tool lets Claude discover tools from a large library dynamically, without every definition being loaded into the context window. It is meant for many tools with few relevant per request.

**Problem 4.** A colleague worries that tools found by tool search will replace earlier ones and break prompt caching. Is the concern valid?

*Answer.* No. Discovered schemas are appended to the request and are not swapped in, so the prompt cache is preserved.